An operations engineer named Lars finds that his note-taking bot missed a Monday planning call on Zoom because its single try at getting in failed and it simply quit. He wants it to keep trying for a few minutes before giving up.

As a production pattern, the Zoom plugin's Linux transcription bot guide (partner-built/zoom-plugin in anthropics/knowledge-work-plugins) wraps the join in `joinMeetingWithRetry(int max_attempts = 5, int retry_interval_ms = 60000)`. With the defaults it makes up to 5 attempts and sleeps 60 seconds between them. There is no sleep after the last attempt, and the function returns false when all attempts fail.

```cpp
bool joinMeetingWithRetry(int max_attempts = 5, int retry_interval_ms = 60000) {
    for (int attempt = 1; attempt <= max_attempts; attempt++) {
        SDKError err = meeting_service->Join(join_param);
        if (err == SDKERR_SUCCESS && waitForJoinCallback()) {
            return true;
        }
        if (attempt < max_attempts) {
            std::this_thread::sleep_for(std::chrono::milliseconds(retry_interval_ms));
        }
    }
    return false;
}
```

Lars can change either default by passing arguments.